**Q: How does `/brand-review` know what my brand guidelines are?**

The `brand-review` skill in Anthropic's Marketing plugin determines the guidelines automatically. If a brand style guide is configured in local settings, the skill tells Claude to use it without asking. If none is configured, Claude is instructed to ask this question: "Do you have a brand style guide or voice guidelines I should review against? You can paste them, share a file, or describe your brand voice. Otherwise, I'll do a general review for clarity, consistency, and professionalism." That leaves three ways to supply guidelines on the spot, with the general review as the fallback when you provide none.